**Offering a tool for just one turn**

A developer who wants a deploy tool available for a single turn on the Claude Messages API cannot get that by making the change expire. Expiry after one turn applies to text only: a plain string or `text` blocks in a turn-scoped system message (`clear_at: "next_user_message"`, beta header `mid-conversation-system-clear-at-2026-08-21`). Mixing in a tool change yields a 400 error stating `a turn-scoped system message supports text blocks only`. The tool change, a beta `tool_addition` or `tool_removal` block, needs its own `role: "system"` message with no `clear_at` field.